**What supplier-quote-request keeps out of the RFQ package**

The supplier-quote-request skill in Claude for Manufacturing never puts the plant's current costs into the RFQ (request for quote) package. The incumbent supplier's unit price, PO number and totals are read for the buyer's own comparison and stay in internal notes, because in the package they would give every bidder the number to land just under. A target price is refused, with the reason stated. The candidate supplier list, single-source finding, missing-items list and figures block also remain internal, outside the package delimiters.